A platform engineer at a grocery-delivery company keeps a checklist for setting up new environments. One team now wants a second organization for its substitution-suggestion experiments, under the same account as production. The checklist has a line that reads "data terms: same as production, nothing to do."

That line is wrong when production relies on zero data retention (ZDR), the arrangement under which Anthropic does not store prompts or responses at rest after responding, apart from legal and misuse exceptions. On the Claude API, Claude Platform on AWS, and Claude Models on Google Cloud (Anthropic managed), ZDR is enabled for each organization separately. It does not automatically extend to other organizations under the same account.

The corrected step is a request to the company's Anthropic account team, which must enable ZDR for every new organization, including this experimental one.